**The default of 1000 when polling session events**

One thousand is the default that applies when a client polls the events of a Claude Managed Agents session without choosing its own value. A session's event list is paginated, so a second parameter exists for moving through the pages. Both go in the query string of `GET /v1/sessions/{id}/events`, which returns right away. The parameter that defaults to 1000 is `limit`, and the other is `page`.